**`EnterWorktree` approval for outside paths in Claude Code**

`EnterWorktree`, the Claude Code tool that moves Claude into a git worktree, needs your approval before entering a path outside the repository's `.claude/worktrees/` directory. Such a move takes the session's working directory, its write access, and project configuration such as `CLAUDE.md` and settings to the new location. Neither an `EnterWorktree` permission rule nor choosing "don't ask again" suppresses the prompt. The only way to skip it is `bypassPermissions` mode.